`The page parameter is not a valid cursor for this request.` is a 400 `invalid_request_error` from the Claude Platform Compliance API's local session list and local session messages endpoints. Local sessions are those that run on users' machines. Both endpoints return it for any `page` token they cannot decode, such as one truncated or altered after storage, or one issued by a different endpoint or under a different parent organization. Resend the unmodified `next_page` value from the previous response to the endpoint and session that issued it.